Sending `user.define_outcome` starts an outcome, an end result graded against a rubric, in a Claude Managed Agents (beta) session:

```json
{
  "type": "user.define_outcome",
  "description": "Build a DCF model for Costco in .xlsx",
  "rubric": { "type": "file", "file_id": "file_01..." },
  "max_iterations": 5
}
```

The event is echoed back on receipt with two additions. One is a `processed_at` timestamp (Java and PHP: `processedAt`; C# and Go: `ProcessedAt`). The other is `outcome_id` (Java: `outcomeId`; PHP: `outcomeID`; C# and Go: `OutcomeID`).